The owner of a small online shop sells party games that customers download and print at home. Laying out each new game by hand takes him days, and he is looking for an example of someone who turned generated story content into files that can go straight to a printer.

A Code with Claude talk in London lists this among its subjects. The talk is about building an AI-powered murder mystery game business with Claude, and its session description includes the line "Generation pipeline for print-ready PDF kits." The output named there matches what the shop owner sells: a kit, delivered as PDF, ready for printing. The same description places the pipeline next to another topic, getting Claude to produce coherent multi-character narratives with interlocking clues. He can find the session on claude.com under the URL title that begins "From idea to income."